Some hosts are out of reach for every credential in the Claude API beta. When a request includes one of those hosts, the API answers with HTTP 400 and sets `error_code` to `credential_host_not_allowed`. The type that describes the accompanying details is `BetaCredentialHostNotAllowedErrorDetails`, an object carrying the same `error_code` value.